**What regex syntax can I use in a Claude structured outputs schema?**

*New to this. I'd like product codes shaped like ABC-1234. How much regex does the schema understand?*

Enough for that. The `pattern` keyword in Claude structured outputs constrains a string with a regular expression, and it handles these features:

- Full matching with `^...$`, as well as partial matching
- The quantifiers `*`, `+`, `?` and simple `{n,m}` cases
- The character classes `[]`, `.`, `\d`, `\w` and `\s`
- Groups written as `(...)`

A full match for three letters, a hyphen and digits looks like this, with the backslash escaped for JSON:

```json
{ "type": "string", "pattern": "^[A-Z][A-Z][A-Z]-\\d+$" }
```

Some rules differ on Claude 5.5 and earlier models.